Two symptoms on Claude Enterprise can share a cause: Claude turning down every request sent from Slack, and members being blocked from opening a new Claude Code session on the web. Checking the product toggles won't resolve either one, since the behavior persists when an admin has enabled Claude in Slack or an owner has enabled Claude Code on the web. Both products are turned off for organizations with customer-managed encryption keys (CMEK).